# Questions and answers about the Canopy build plan

**What is the Canopy build plan?**
It is the file prompts/canopy/BUILD_PLAN.md in Anthropic's GitHub repository anthropics/riv2025-long-horizon-coding-agent-demo. The repository was built for the AWS re:Invent 2025 demo and has since been archived. The plan describes Canopy, a JIRA-like project management app, for an autonomous coding agent to build.

**How is success measured?**
Five groups of criteria apply: functionality, user experience, technical quality, visual design and build.

**Does the plan care how the app looks?**
It does, and visual design is a category of its own. The forest canopy palette must be applied consistently, spacing must follow an 8px grid, and animations must run smoothly at 60fps. Every interactive element needs a visible focus state. The dark theme has to be fully polished and, in the plan's words, "not an afterthought".

**Which parts of the work are treated as critical?**
The shared API contract in shared/ is the foundation. Beyond it, the plan lists a monorepo workspace set up so that shared/ resolves correctly, and a DynamoDB single-table design with global secondary indexes that is right before handlers are written. It also lists smooth drag and drop on the board, which it calls core UX, and clear rules for sprint state transitions.

**Does the agent put the app into production?**
No. The plan's note on build output reads: "Deployment is handled separately via CI/CD - agent only builds the app".

**Can the repository be deployed as it stands?**
Its README says the code is provided as-is for reference and should be treated as a starting point, not a production-ready template.